In a grant-writing tool on the Claude API, a lead agent drafts the proposal while helper requests pull deadlines and eligibility rules from funders' pages. The developer copied the lead's model and effort settings into every helper, assuming that they had to match.

They do not. These helpers are subagents, separate requests with their own contexts that return only a finding, and their model and effort level are a choice apart from the main agent's. Both settings should be matched to the subtask. Extracting a deadline is a different job from writing a persuasive narrative, so other settings are worth testing for it.

The result is judged on the entire task: its seconds, its quality and its cost. A helper that looks quick in its own logs has not succeeded if the finished proposal arrives later, reads worse or costs more.